# How to Generate a Zoom Video SDK Signature in Node.js

These steps follow the Video SDK authorization reference in the partner-built Zoom plugin for Claude. The result is a JWT (JSON Web Token) signature that authenticates a user joining a video session.

**1. Collect the prerequisites.** Get a Video SDK Key and Secret from the Zoom Marketplace at marketplace.zoom.us, where sign-in is required. You also need server-side code to create the signatures.

**2. Validate the user.** The reference's security guidelines say to validate the user before generating a signature and never to generate one for unauthenticated users.

**3. Build and sign the payload on the server.** The reference's example uses the `jsonwebtoken` package:

```javascript
const jwt = require('jsonwebtoken');

function generateSignature(sdkKey, sdkSecret, topic, role, userIdentity) {
  const iat = Math.floor(Date.now() / 1000) - 7200; // 2 hours ago
  const exp = Math.floor(Date.now() / 1000) + 10;   // 10 seconds from now
  
  const payload = {
    app_key: sdkKey,
    tpc: topic,
    role_type: role,
    user_identity: userIdentity || '',
    iat: iat,
    exp: exp
  };
  
  return jwt.sign(payload, sdkSecret, { algorithm: 'HS256' });
}
```

The payload is signed with the SDK Secret using the `HS256` algorithm. When the caller supplies no `userIdentity`, the `user_identity` claim becomes an empty string.

**4. Generate the token just before joining.** The function places `iat`, the issued-at timestamp, 2 hours in the past and `exp`, the expiration timestamp, 10 seconds ahead. This is the short-lived token that the reference recommends, and 10 seconds is sufficient because the token is created right before the join.

**5. Keep to the remaining guidelines.** Do the signing server-side so that the SDK Secret is not exposed in client code, and use short expiry times instead of long-lived tokens.